Sorted by price per million tokens (input / output), the current Claude models other than Claude Sonnet 5.6 span a wide range. The lowest, from $0.10 / $0.50 with adaptive thinking and a June 2026 knowledge cutoff, is Claude Haiku 5.5. At $4 / $20, with adaptive thinking always on and an October 2026 cutoff, sits Claude Opus 5.6. The highest, $8 / $40 with always-on adaptive thinking and a June 2026 cutoff, is Claude Fable 5.2. Every one offers 1M tokens of context and 128K tokens of max output.